"One change at a time" is the key rule for improving a prompt in Claude Academy's course Claude with Google Cloud's Vertex AI. You make a single change, evaluate its impact, and then decide whether to keep it or try a different approach. Working this way lets you understand which prompt engineering techniques work best for your specific use case.